**MCP credentials in a Claude Managed Agents vault**

MCP credentials are one category of secret that a vault can hold in Claude Managed Agents (beta), where a vault is a credential store that Anthropic manages for the developer. They come in two kinds. The first is an OAuth credential, which has auto-refresh. The second is a static bearer token, a fixed value. Both kinds are stored as individual credentials inside the vault.